# Narrowest tool first: a decision guide for Claude Platform agents

The computer use tool can drive any application that a human can, because Claude works a full desktop through screenshots, mouse actions and keyboard actions. That makes it the most general Anthropic-provided option. It is also the slowest, since Claude typically needs a new screenshot after each batch of actions. Ask these questions before choosing it for a Claude API agent.

**Is the work reading files, editing them and running commands?** Use the text editor tool (type `text_editor_20250728`, name `str_replace_based_edit_tool`) with the bash tool (type `bash_20250124`, name `bash`). The editor reads and modifies files, bash runs tests and builds, and the agent cycles through inspect, edit, test and repeat. Both are client-executed, so your application controls which files and commands are accessible. For untrusted code, add a constrained working directory and a command allowlist.

**Does everything happen in webpages?** Filling forms, reading page content and working across tabs suit the browser use tool, which is a closer fit than computer use. Its JSON entry in the `tools` array is `{ "type": "browser_toolset_20260801" }`. It takes no `name`, and its `configs` field turns individual member tools off.

**Does the task need GUI interaction that the specific tools cannot reach?** This is where computer use, declared as `{ "type": "computer_toolset_20260801" }`, applies. Typical cases are:

- legacy software without an API
- a step that has to be verified visually
- a workflow that spans multiple desktop apps

When a narrower tool covers the use case, prefer it. Computer use is the choice when nothing else fits.